Consider a Claude Sonnet 5.5 request that a safety classifier refuses and that Claude Sonnet 5 then answers through server-side fallback, a Claude API beta. If the answer arrives without any thinking text, check the original request's thinking type. One type is replaced with `thinking: {"type": "disabled"}` on that particular fallback, and it's also a type that no `fallbacks` entry is allowed to specify. The type in question is `between_tools`.